**Confirming that machines resolved identical managed settings**

Comparing one hash across a fleet shows which Claude Code machines ended up with the same managed settings. Claude Code v2.1.274 or later computes it as SHA-256 over the unredacted resolved settings in whitespace-free JSON with recursively sorted keys. Since someone could recover a short policy by hashing guesses, it requires an opt-in in the launch environment or the `env` block of managed settings, user settings, or `--settings`:

```bash
export OTEL_LOG_MANAGED_SETTINGS=1
```

The hash then appears as `managed_settings.resolved_sha256` on `claude_code.managed_settings_resolved` OpenTelemetry events, except `refused` ones and sessions where no managed settings resolved.